**Q: What did the McGovern Foundation's president say about Grant Guardian?**

Vilas Dhar, President of the Patrick J. McGovern Foundation, began with a criticism of the sector's tools: "Philanthropy has often worked at a disadvantage—navigating complex and important decisions with technology that's not fit for purpose." He then placed the foundation's financial review tool against that background, saying: "Grant Guardian is an early example of how AI systems like Claude can support a different kind of practice that helps foundations engage more thoughtfully, understand more deeply, and better align their work with the needs of partners at the frontlines of social change." Both remarks appear in Anthropic's customer case study on the foundation.